**Making an Apache-hosted Zoom web app cross-origin isolated**

To use SharedArrayBuffer, the JavaScript shared-memory API behind Zoom Meeting SDK Web features such as 720p video sending, a site has to be cross-origin isolated. When Apache serves the site, the following block supplies the two HTTP headers involved:

```apache
<IfModule mod_headers.c>
    Header set Cross-Origin-Opener-Policy "same-origin"
    Header set Cross-Origin-Embedder-Policy "require-corp"
</IfModule>
```

The block goes in `.htaccess`. This configuration comes from the SharedArrayBuffer guide of the partner-built Zoom plugin in anthropics/knowledge-work-plugins.